**Three ways Claude works on a question: web search, extended thinking, and research**

Claude has three capabilities for finding information and solving problems: web search, extended thinking, and research. They differ in where the answer comes from and in how much work Claude does to reach it, so each one fits a different kind of need.

Web search suits direct, factual questions. When one or two tool calls will produce the answer, web search is the best match. A tool call here is a single action that Claude takes to fetch information, such as running a search.

Extended thinking is aimed at problems where the difficulty lies in the reasoning. It does best on complex tasks that need no recent information from the web, and it gives Claude room to look at a problem from several angles before settling on a conclusion.

Research handles the largest information-gathering jobs. It is the optimal choice when a thorough answer needs five or more tool calls carried out over 1-3 minutes.

The number of tool calls marks the line between the two features that gather information: one or two points to web search, and five or more points to research. Extended thinking sits on another axis, because its value comes from deeper reasoning and not from fetching material.

Extended thinking and research also work as a pair. With both in use, Claude plans its approach with care and then carries out broad information gathering. Investigating emerging technologies for a business proposal is one task that benefits from the combination, and analyzing several scientific papers for a research project is another.